`search_tools`, `list_toolsets` and `run_tool` are the first three names in the tool list that the Claude marketplace shows for the Check server. That server connects Claude to the Check Payroll API. Unlike neighbors such as `approve_payroll` or `create_company`, these three names refer to tools and toolsets themselves and not to a payroll object.

```
search_tools
list_toolsets
run_tool
```